# Runbook: onboarding a team's GitHub repository to the Claude API

Use this runbook when a team wants its GitHub Actions workflows to act as an Anthropic service account without storing a credential. The work is done with the Anthropic Terraform provider by an organization admin at a terminal.

**1. Sign in with organization scope.** These resources use the default provider block, so make an admin profile active first:

```sh
ant auth login --profile admin --scope org:admin
```

**2. Look up two GitHub IDs.** Put the team's repository in place of the sample name:

```sh
gh api repos/example-org/research-agents --jq '.id, .owner.id'
```

The first value printed is the repository's ID and the second is its owner's. Assign them to `github_repository_id` and `github_repository_owner_id`, both declared as strings even though the values are numeric.

**3. Check for an existing issuer.** A federation issuer registers the source of identity tokens. If the organization already has one for GitHub Actions, import it into Terraform and set `name` to its current name; don't create a second. Should that issuer back a rule with the `org:admin` scope, later changes to it belong in the Claude Console.

**4. Confirm the five resources are present.**

| Resource | Purpose |
|---|---|
| `anthropic_workspace` | The team's workspace |
| `anthropic_service_account` | The identity that workflows act as |
| `anthropic_workspace_service_account` | Membership, through `workspace_id`, `service_account_id`, and `workspace_role = "workspace_developer"` |
| `anthropic_federation_issuer` | `issuer_url = "https://token.actions.githubusercontent.com"`, with signing keys from OIDC discovery |
| `anthropic_federation_rule` | Which runs may act as the account |

**5. Apply, then step down.** Run `terraform apply`. The `admin` profile remains active afterward, so finish with `ant profile activate default`.